The minimum viable eval in Claude Academy's Introduction to Evals course is a small test for models, built for Meridian, a fictional engineering consultancy, in six steps:

1. Choose a grader for each field.
2. Design the set of cases.
3. Write down the expected answers.
4. Set up the LLM judge for the free-text field, the top risk.
5. Run the models and grade their answers.
6. Hand-grade a sample before trusting the judge.

A grader is anything that grades an answer, a case is an input with its expected answer, and an LLM judge is a second model that decides whether an answer is right.